Two colleagues at an architecture firm keep having the same argument over lunch. Dana says that AI answers can be trusted and uses them freely. Marcus says that they can't and refuses to look at them. Each wants the other to concede, and the conversation never moves.

Both would benefit from "Can you trust what AI tells you?", a 5-minute video tutorial on Claude Academy. It asks viewers to reframe the question of trusting AI, moving it from a simple "yes" or "no" to something more nuanced. Dana and Marcus are each defending one of the two answers that the tutorial asks people to look beyond. After watching it at https://academy.claude.com/tutorials/can-you-trust-what-ai-tells-you, they could discuss how much scrutiny a particular AI answer deserves, which the video shows viewers how to set.